**Offering once, always or no in Python (Claude Agent SDK)**

A Python approval prompt can let the user allow a tool call once, allow it always, or decline. The "always" branch has to save a rule so later sessions stop asking about matching calls. It does so by keeping the suggestions destined for `localSettings` and passing them to `PermissionResultAllow` as `updated_permissions`. This code needs version 0.1.80 or later of `claude-agent-sdk`, and `ask_user` stands in for the application's own prompt UI.

```python
async def can_use_tool(tool_name, input_data, context):
    choice = await ask_user(f"Allow {tool_name}?", ["once", "always", "no"])

    if choice == "always":
        persist = [
            s for s in context.suggestions if s.destination == "localSettings"
        ]
        return PermissionResultAllow(
            updated_input=input_data, updated_permissions=persist
        )
    if choice == "once":
        return PermissionResultAllow(updated_input=input_data)
    return PermissionResultDeny(message="User declined")
```